An `org:admin` access token is the default credential for sensitive actions in the Admin API. In a Claude Console organization, these are the requests that can change who has access, weaken the organization's protections or move its data. The token is short-lived, which limits the harm if it leaks. API keys, by default, can't perform these requests at all, and a rejected attempt returns a 403 with `api_key_sensitive_actions_disabled`. One sensitive action, the user profile `data_controls` request, uses a token with another scope.